An empty default can make an Enterprise Frontier Safeguards (EFS) storage stack wider than intended. Left blank, one CloudFormation parameter lets the roles accept Anthropic's calls for the entire organization named by `OrganizationId`. For a company that offers Claude to its own customers, that can cover its other customers too. A bucket meant for a single such customer must therefore not be deployed with the blank, no matter which side deploys. The value starts with `uprof_`, comes from the company, and has to match any value already written in the file. The parameter is `UserProfileId`.